TL;DR first, then number, mechanism and caveat, with hedging matched to the degree of confidence: Anthropic's data team wrote this structure for findings into the analytical writing skill of its Claude Tag agent in Slack. Skills are markdown instruction files for Claude. To keep a question like "where are users dropping off in onboarding?" consistent across responses, canonical stage definitions for key product funnels went into the funnel analysis skill. Choices of chart type per question, color palettes and when a table beats a plot belong, per the team's August 2026 article, to the charting skill.